An image-cropping tool is the lighter option for improving Claude Fable 5.1's work on complex visual inputs such as dense charts. It returns a chosen region of an image, cropped and enlarged. The full benefit comes from running the model as an agent with a container that holds the raw files and image-processing libraries, but the cropping tool alone also helps where a container is too much overhead.